When a security team asks for budget, the most useful evidence is usually the organization's own baseline. That reasoning is why Anthropic's Michael Moore tells teams to take current measurements on his seven project metrics, unwelcome as the numbers may be, and bring them to leadership and the board. The metrics and this advice come from his December 18, 2026 article "Seven security projects for defenders to start now."